The advisor tool is a Claude Platform feature that pairs two models with different roles. The executor model is the faster one and does the generating. The advisor model is the more capable one, and the executor can consult it in the middle of generation to get a plan or a course correction.